**Q: I'm new to this. Why does the speed-to-lead digest put two time figures at the top instead of just one response time?**

A: Each figure does a different job. The speed-to-lead skill in Anthropic's Small Business plugin leads its digest, the summary of a scheduled run, with the median time to draft and the waiting time of the oldest draft. Its worked example shows:

```
7 inquiries · median time to draft 4 minutes · oldest draft waiting 6 h 40 m
```

The skill treats the median time to draft as proof that it works overnight. The oldest-draft figure nudges the owner to approve the batch, and the skill calls it the number that keeps response time honest, since drafts wait for the owner's approval before they are sent.